**If my lead agent can spawn a test writer, must workflow runs in Claude Managed Agents be able to use the test writer too? I only want reviewers fanned out over files.**

No, you can keep it out. In the `multiagent_20261001` config of Claude Managed Agents (beta), `subagents` and `workflows` each carry their own `predefined_agents` list and their own `inline_agents` setting. An engineering lead can therefore delegate directly to three roster entries while offering a single agent to workflow runs, which handle work with many pieces. With the Python SDK, where `reviewer` and `test_writer` were created earlier through `client.beta.agents.create`:

```python
multiagent={"type": "multiagent_20261001",
            "subagents": {"type": "enabled",
                          "predefined_agents": [reviewer.id, test_writer.id, {"type": "self"}],
                          "inline_agents": {"type": "disabled"}},
            "workflows": {"type": "enabled",
                          "predefined_agents": [reviewer.id],
                          "inline_agents": {"type": "disabled"}}}
```

The test writer and the lead's copy appear only as subagents; workflow runs list just the reviewer.